A theater's rehearsal-scheduling app tops up funds whenever a job reports that it ran out of money. One evening a job sits still, with one agent out of budget and another waiting for the stage manager's approval, and the top-up never triggers.

In a Managed Agents multiagent session (beta), a pending ask outranks the cap. When one thread waits on `requires_action` and another is paused at `budget_reached`, the session-level report is `requires_action`. Code that watches only for `budget_reached` at session level misses this state.

The pending request still needs an answer, and the session budget does not block it. An answer is a settle event, one that finishes work already in progress, such as `user.tool_confirmation`, `user.tool_result` or `user.custom_tool_result`. Settled results are recorded without a new model request, so the paused work continues only after the budget is changed or removed.